A payroll startup uses Claude Sonnet 4.6 to write small functions for overtime rules. Now and then a function mishandles a shift that crosses midnight, and a reviewer catches it days later.

A self-check instruction at the end of the prompt fits this problem. The pattern is "Before you finish, verify your answer against [test criteria]," with the bracket replaced by real conditions:

```text
Before you finish, verify your answer against these cases: a shift crossing midnight, exactly 40 hours, and zero hours.
```

Such an instruction catches errors reliably, especially in coding and math, and overtime code involves both.

One model is an exception. On Claude Opus 5 the line should be removed, since that model verifies its work well without being asked. Keeping it can lead to over-verification, meaning more checking than needed, which adds tokens and latency.